**Learning to test and grade prompts for Claude**

Anyone who needs to evaluate prompts written for the Claude API can find lessons on Claude Academy about a typical evaluation (eval) workflow, how test datasets are generated, and how the eval is run. Two kinds of grading each get their own lesson: model based grading and code based grading. The module that holds this material is "Prompt evaluation", part of the course "Building with the Claude API".